**Memo to the product team: what to expect from our coding assistant on Claude Sonnet 5**

Our assistant is switching from Claude Sonnet 4.6 to Claude Sonnet 5 on the Claude API. Coding and agentic tasks are particular strengths of the new model, and it performs well on existing Claude Sonnet 4.6 prompts without changes, so we are keeping ours. Response length, effort level and adaptive thinking are among the behaviors that most often need tuning. This memo covers the first two.

**Length will vary.** Claude Sonnet 5 has no fixed verbosity. Expect a question such as "which file defines this class?" to get a short reply and an architecture discussion to get a long one. For the sidebar view, where space is tight, we are adding this line:

```text
Provide concise, focused responses. Skip non-essential context, and keep examples minimal.
```

**Report habits with a good sample.** If you notice a particular pattern such as over-explaining, we can add instructions against it. Please send a reply written the way you want it, because positive examples of appropriate concision tend to be more effective with Claude Sonnet 5 than negative examples or lists of things to avoid.

**Effort differs by feature.** The effort parameter sets how much intelligence we buy with tokens. Everyday chat stays at `high`, which balances the two for most uses. Multi-file agent runs, our hardest coding work, move to `xhigh`, the level recommended for such cases. We are holding `max` in reserve, since it offers absolute maximum capability but places no constraints on token spending.